**Q: `rewindFiles()` refuses to run on my work machine. Is this a bug in the Claude Agent SDK for TypeScript?**

It may be intended, so check your managed settings first. Version 0.3.331 of the SDK changed `rewindFiles()` to refuse when managed settings have this value:

```ts
fileCheckpointingEnabled: false
```

If the managed settings on your machine turn file checkpointing off that way, the refusal is the expected behavior from 0.3.331 onward.

The same release also fixed a real bug in `rewindFiles()`: it had deleted files after a restore had failed. An app that calls `rewindFiles()` needs 0.3.331 or newer to have that fix.